An instructor at a coding bootcamp is automating feedback on assignments and wonders whether a second AI pass is worth paying for. Her grading follows a written rubric, and a wrong grade causes far more trouble than a short delay. Anthropic's April 2026 article on multi-agent coordination patterns recommends the generator-verifier pattern, where one agent produces output and another accepts or rejects it with feedback, under two conditions: output quality is critical, and evaluation criteria can be made explicit. Rubric-based grading is one of the uses Anthropic names. The others are code generation (one agent writes code, another writes and runs tests), fact-checking, compliance verification, and any domain where an incorrect output costs more than an additional generation cycle. The instructor's rubric supplies the explicit criteria that the verifier needs.